Two teams ingest activities from the Compliance API on Claude Platform. The first launches a job every 30 minutes on workers that remember nothing, and seeing some of the same time range twice causes it no trouble, so window polling is its match. The second wants each activity as soon after it occurs as possible, does not want to fetch drained pages again, and has a database where a cursor can survive between runs. That team should read the Activity Feed with cursor-driven incremental reads.